**What's a `memver_...` ID? I only recognize `mem_...` from my Claude Managed Agents memory store.**

The two prefixes name different objects. A `mem_...` ID identifies a memory, which is one text document inside a memory store (workspace-scoped storage that persists across sessions). A `memver_...` ID identifies a memory version: a snapshot recorded for a single mutation of a memory.

A memory can be updated by its ID, but its versions are immutable, which is why they serve as the store's audit and rollback surface. They live under `/v1/memory_stores/{memory_store_id}/memory_versions`.

Memory store endpoints are in beta. Their requests carry `anthropic-beta: agent-memory-2026-07-22`, and adding `managed-agents-2026-04-01` to the same request returns a 400.